**Q: Could I mint tonight's JWT this morning, with `iat` set to 11 p.m., and hand it to the job in advance? It's for Workload Identity Federation with Claude.**

What matters is the moment of exchange. When Anthropic verifies the JWT, `iat` (issued-at) must not be in the future and `exp` (expiry) must be in the future. An exchange attempted before 11 p.m. would fail on `iat`, beyond the 30-second clock-skew leeway that Anthropic applies to `exp`, `nbf` and `iat`.

Setting `iat` to this morning and `exp` to midnight runs into another limit: `exp` minus `iat` can't exceed the issuer's maximum lifetime. That maximum is 1 hour by default, and you can configure it for each issuer in the Claude Console.